**A spreadsheet with no spreadsheet program running**

An engineer at a research shop runs an earnings agent behind her firm's own workflow engine. Nobody has Excel open during those runs, yet the analysts expect a workbook at the end. She wants to know how the agent can deliver one.

Anthropic's financial-services GitHub repository handles this with the xlsx-author skill, which ships inside the earnings-reviewer agent plugin. The skill has Claude produce a `.xlsx` file on disk instead of driving a live Excel workbook. This way of working is called headless, meaning no Office application is open. The skill's description says it is "for managed-agent sessions with no open Office app," which is the case she faces when the agent is deployed through the Claude Managed Agents API.